A mobile developer has spent the day on one bug with Claude Code. The early exploration is crowding the conversation, but she wants the last few exchanges kept word for word. She also wants to report an odd behavior that appeared across several sessions this week.

Claude Code 2.1.141 added tools for both. In the Rewind menu, "Summarize up to here" compresses earlier context while keeping recent turns intact. For her report, `/feedback` can include recent sessions from the last 24 hours or 7 days, which suits issues spanning more than the current session.

The same release lets her narrow the session list in agent view to one directory, such as this app's folder:

```bash
claude agents --cwd <path>
```